Geologists at a survey company hand Cowork, in Claude Desktop, large map and sensor files, and they keep running out of room for working files. They have been splitting datasets into small batches to get by. Their administrator manages a third-party (3P) deployment.

The setting for this is `coworkVmDiskSizeGB`, which Claude Desktop v19.9903.0 (2026-12-10) added for 3P deployments. It sets the size of each user's disk for Cowork's working files, from 10 to 100 GB. If it is unset, the size is 10 GB.

The administrator picks a value in that range, such as 50. An existing disk keeps its files, and it grows at the next start, provided that the computer has 5 GB free. He asks geologists with nearly full laptops to clear at least 5 GB first.